**Finding who created an API key**

To learn who created an API key in a Claude Platform organization, fetch the key by ID with an Admin API key and read the creator object. In Anthropic's example it looks like this:

```json
{ "id": "user_01WxYzAbCdEfGhJkMnPqRsTu", "type": "user" }
```

A second object in that example holds the same user ID under `user_id`, with `type` set to `"user_actor"`. In the Admin API's Retrieve API Key response, the creator object is `created_by` and the second one is `principal`.